**`fail` and `unknown`: two completed scans, two responses**

`completed` with `fail` and `completed` with `unknown` are content scan results that block a plugin version in Claude Platform's Plugins API. For `fail`, read `reason` in the `content_scan` object to learn the main concern, change the files, and store a new version. The concern can instead be accepted by allowing the failed scan in claude.ai. For `unknown`, start by storing a new version. If that version also reads `unknown` and you have nothing to change in the files, contact support.